**Q: I've written Pulumi in TypeScript for a while but still trip over `Output<T>` and `apply()`. My understanding is that pulumi-best-practices in the Claude plugin is the skill for that. True?**

True. The listing for the Pulumi plugin in the Claude plugin marketplace names questions about `Output<T>` or `apply()` usage as a reason to load the `pulumi-best-practices` skill. The same skill is meant for times when a user is writing, reviewing or debugging Pulumi TypeScript/Python programs, so it applies to Python work as well as TypeScript. The listing gives two more triggers for `pulumi-best-practices`: wanting to create `ComponentResource` classes, and needing to refactor resources.